**Which project content counts as a stored file in Claude**

Files synced from GitHub or Google Drive don't use up a classic Claude project's file allowance, and neither does pasted text or a file that has been converted to text. What does count is anything kept in its original format, PDFs and images for example. For those, a classic project holds up to 2000 files. Projects of the new version follow different limits.